**Q: I heard the Katana plugin for Claude comes with ten tools, including one for writing and not just reading. Is that right, and what are they called?**

Yes, that's right. The Claude marketplace listing for Katana Cloud Inventory, inventory management software for product businesses, names ten tools, and `api-write` appears next to `api-read`. The full list is:

- `analytics-query`
- `analytics-tables`
- `api-read`
- `api-write`
- `get-endpoint`
- `get-guide`
- `list-endpoints`
- `report-feedback`
- `search-endpoints`
- `search-help-center`

Two of the names begin with "analytics," two begin with "api," and three refer to endpoints: `get-endpoint`, `list-endpoints` and `search-endpoints`. The remaining three are `get-guide`, `report-feedback` and `search-help-center`.